**From one operation to eight: the small Zoom Meetings tags**

A single operation makes up the PAC tag, the smallest grouping of Zoom Meetings API endpoints. Counting upward, two operations fall under In-Meeting Apps and two under Templates; three under Summaries and three under Surveys; four each under H323 Devices, Live streaming and SIP Phone; five each under In-Meeting Features and Tracking Field; six under Archiving; seven under Polls; and eight under TSP. The figures come from the tag index in `meetings.md`, the Meetings reference of the partner-built Zoom plugin in Anthropic's anthropics/knowledge-work-plugins repository.